**Java SDK: which package has the ordinary request and response types?**

*Calling Claude from Java, no beta features. Imports for the request params, the model, and the reply?*

All of them are in `com.anthropic.models.messages`, the Anthropic Java SDK's package for non-beta request and response types. It contains `MessageCreateParams`, `Model`, `Message` and `StopReason`, along with the family of classes whose names begin with `StructuredMessage` (written `StructuredMessage*`).

```java
import com.anthropic.models.messages.Message;
import com.anthropic.models.messages.MessageCreateParams;
import com.anthropic.models.messages.Model;
import com.anthropic.models.messages.StopReason;
```

These are the types that go with `client.messages()`, the non-beta path to the Claude API. Check the full package name when your IDE offers an auto-import for `MessageCreateParams`, because `com.anthropic.models.beta.messages` has a class of the same name.